**Q: Two of our teams want to upload custom skills with the same display name. Will that collide? And is a display name even required?**

It won't collide, and it isn't required. When you create a custom skill for Claude Managed Agents (beta), `display_name` is an optional field. An explicit value can be up to 255 characters and doesn't need to be unique within your workspace, so both teams can use the same one.

If you leave the field out, the display name comes from the `name` field in the skill's `SKILL.md` file.

The spelling varies by SDK: `displayName` in Java and PHP, and `DisplayName` in C# and Go. Attaching a custom skill to an agent uses the `skill_*` ID returned at creation.